Performing tasks, manipulating data, and giving more dynamic and accurate responses were the three benefits Anthropic claimed on May 30, 2024 for linking Claude to external tools and APIs. The claim accompanied the general release of that link across the Claude 3 model family. The feature credited with these results is named tool use.